**Q: During a dependency outage, does the Zoom plugin's architecture still accept meeting commands by queueing them? That's how I remember it.**

Yes, that is the fallback. In the fallback matrix of the Zoom plugin's reference "Distributed Meeting Creation and Event Processing with Fallbacks" (anthropics/knowledge-work-plugins), the primary response to a dependency outage is to open the circuit breaker, a guard that blocks calls for a cool-down period after repeated failures. The fallback is to serve a degraded status and queue commands. The example `createMeetingCommand` shows both parts: when the breaker refuses a call, the input is published to `'meeting.create.delayed'` and the caller receives a degraded status.

```ts
if (!deps.breaker.canCall()) {
  // degraded mode: queue command for delayed processing
  await deps.queue.publish('meeting.create.delayed', input);
  return { accepted: true, mode: 'degraded_queued' };
}
```